**Reference: tool names on the BambooHR listing for Claude**

The BambooHR listing in the Claude marketplace publishes the names of tools, the individual operations that Claude can use once BambooHR is connected. The table below sorts those names by subject. Several carry version suffixes, and the punctuation differs between them: two goal tools end in `v1_2` with an underscore, while two field tools end in `v1-2` with a hyphen.

| Subject | Tools include |
|---|---|
| Goals | `create-goal`, `close-goal`, `delete-goal`, `create-goal-comment`, `delete-goal-comment`, `get-alignable-goal-options`, `get-goal-aggregate`, `get-goals-aggregate-v1_2`, `get-goals-filters-v1_2` |
| Employees | `get-employee`, `get-employee-table-data`, `get-employees-directory` |
| Datasets and fields | `get-data-from-dataset-v2`, `get-fields-from-dataset-v1-2`, `get-field-options-v1-2` |
| Hiring | `get-applications`, `get-application-details`, `create-application-comment`, `get-job-summaries` |
| Time off | `create-time-off-request` |
| Global workers and remote hiring | `get-bhr-global-worker`, `convert-remote-currency`, `get-remote-contractor-eligibility-questionnaire-schema` |
| Dates | `calculate-date` |

Goals form the largest of these groups, with nine names. Two of them are easy to confuse: `get-goal-aggregate` uses the singular "goal" and has no suffix, whereas `get-goals-aggregate-v1_2` uses the plural and is versioned.

All six of the employee and dataset names begin with `get-`. The hiring group has three `get-` names and one `create-` name, `create-application-comment`. Comment tools thus appear for both applications and goals, and the goal group pairs `create-goal-comment` with `delete-goal-comment`. Two names, `calculate-date` and `convert-remote-currency`, begin with verbs that no other name in the table uses.